The problem report in the Claude Code VS Code extension, opened with **Report a problem**, `/bug` or `/feedback`, goes to Anthropic when two conditions hold at submission: you are signed in to Anthropic, and your connection is first-party, meaning it does not go through a third-party provider. In that case Claude Code sends the report itself. This behavior requires Claude Code v2.1.229 or later. Outside those conditions, nothing is transmitted.